**Workload Identity Federation, interactive OAuth and auth profiles in the Python SDK**

Workload Identity Federation, interactive OAuth and auth profiles were added to the Anthropic Python SDK client in version 0.98.0, released on 2026-05-04. That release also supported setting headers through environment variables. One day later, version 0.99.0 (2026-05-05) let the client target a workspace for the OIDC (OpenID Connect) federation token exchange.